**Where the MCP Inspector keeps the values you type for a server**

Not every value entered for a server in the MCP Inspector web client ends up in the same place. An OAuth client secret goes to the secret store, and so does each `env:` value of a stdio server. Anything typed as a header, by contrast, appears verbatim in the catalog file that lists the servers, because Server Settings saves **Headers** there as written.